**I figured an export is a full clone of my Claude Desktop setup, logins and all. Is it?**

It isn't. A Claude Desktop on third-party (3P) export leaves these behind:

- Sign-ins, saved API keys, and connectors
- Tool permissions such as **Always allow** and **Blocked**
- Desktop extensions, marketplaces, and plugin settings
- Plugins other than those you uploaded
- Environment variables for Code sessions
- App preferences such as language, theme, and notifications

Plan to set these up again on the new device. Some preferences do move, such as keep-awake settings and prompt suggestions, but a tool you blocked on the old device isn't blocked after the import.